To learn the rules of prompt caching within Claude Academy's course "Claude with Google Cloud's Vertex AI", a learner goes to the same module that teaches extended thinking, image support and citations. Those four subjects, with prompt caching treated across several lessons, are grouped under the module title "Features of Claude", which follows the module on Retrieval Augmented Generation.